Everything at a bicycle-courier dispatch firm is bought through one cloud account, and the lone backend engineer assumes that a long-running route-review agent means signing up for a second set of keys first.

Claude Managed Agents, Anthropic's beta agent harness for long-running work, takes either of two kinds of credentials: those for the Claude API, or those for a cloud platform that offers Managed Agents. The platforms are Amazon Bedrock, Claude Platform on AWS, and Claude Models on Google Cloud (Anthropic managed), where some features and session behavior differ from the Claude API.

Credentials alone are not enough. Every request to a Managed Agents endpoint also needs a beta header, which the SDK and the `ant` CLI add, and which raw HTTP sends as `anthropic-beta: managed-agents-2026-04-01`. Cloud or self-hosted sandboxes further require an organization without HIPAA readiness enabled.